A team that runs the same Claude model on the Claude API and on Claude in Microsoft Foundry faces one prompt caching threshold on both. The model's minimum cacheable prompt length also carries over to Claude Models on Google Cloud (Google managed) and to Claude Platform on AWS. One platform needs its own lookup for minimums, usage field names and failure behavior: the AWS-operated Amazon Bedrock (`bedrock-mantle`), whose guide is at https://docs.aws.amazon.com/bedrock/latest/userguide/prompt-caching.html.